**Custom roles in Claude Enterprise: do they get web search too?**

Those that can use chat do. In a Claude changelog entry dated December 16, 2026, Anthropic said that on January 15, 2027, web search would be added to custom roles that can use chat in Enterprise organizations. That is the same day web search was set to turn on for existing Enterprise organizations that haven't saved a setting for it. Web search gives Claude the ability to search the web and read linked pages. Organizations with HIPAA or CMEK, and those on K-12 programs, aren't affected, according to Anthropic.